# Changing a conversation in flight on Claude Sonnet 5.6

Long-running agents on the Claude Messages API rarely finish with the same instructions, tools and context that they began with. Claude Sonnet 5.6 provides dedicated ways to make such changes, and they matter because edits to earlier turns return errors by default on this model.

Two capabilities are new for developers coming from Claude Sonnet 5, Claude Sonnet 4.6, Claude Sonnet 4.5, Claude Sonnet 4 or Claude Haiku 4.5. First, a system message can be added partway through a conversation. Second, the tools can be changed mid-conversation, a feature that is in beta. An agent that moves from a research phase to a writing phase can use the first to receive new instructions and the second to receive a different set of tools.

Taking a tool away deserves particular care. The obvious approach, omitting it from the next request, is treated as an edit. That approach is unreliable even in cases where the API accepts the request, since Claude Sonnet 5.6 might continue to call the missing tool. The right mechanism is a `tool_removal` block, also in beta.

Old tool results can leave the context as well. Context editing with `clear_tool_uses_20250919` clears them, and here Claude Sonnet 5.6 differs from Claude 5.5 and earlier models, which are warned in advance. Claude Sonnet 5.6 receives no such warning and might run the tools again to retrieve what was cleared. A second risk is shared by Claude Sonnet 5.5 and Claude Sonnet 5.6: either one can fabricate a value that has been cleared. An agent that uses this clearing should be tested to confirm that the results it still needs later in the task are kept.